**Where do I go to turn on Claude's incident response for Slack? And does each team get its own config?**

Go to `claude.ai/oncall`. You can also reach the same page by opening **Code** in claude.ai and clicking **On-call** in its sidebar. That page is where Claude Tag on-call, the feature that has Claude work incidents with your team in Slack, is set up.

There isn't a separate configuration per team on that page. It shows one on-call for your entire organization, so anyone else who can open it sees the same settings you do. The feature is offered on the Team and Enterprise plans, and on Enterprise only an Owner or a Claude Tag admin can open setup.